Before a budget meeting, the head of a company's legal department expects the chief financial officer to ask whether other in-house teams really use these new writing and analysis tools, or whether he would be an outlier. He wants a number with a name attached.

The 2026 FTI Consulting / Relativity General Counsel Report supplies one. It found that 87% of general counsel reported generative AI use within their teams, compared with 44% the prior year, so the share nearly doubled in one year. The figure measures what general counsel said about their teams. Anthropic cites the finding in the foreword of its guide "Claude for the legal industry", and in the meeting he can attribute both percentages to the FTI Consulting / Relativity report.